**`clock.now()` on the Claude Code mock clock**

`clock.now()` returns the current time on the mock clock that `mock.clock(on)`, from `claude-code/testing`, creates in a test for a Claude Code mod. The value is the same one that the mod's own `$.clock.now()` call resolves to. Because the mock clock changes only when the test moves it, the number is predictable.

```typescript
const clock = mock.clock(on, { now: 5000 })
expect(clock.now()).toBe(5000)
```